**`ClientConfig` in `rmcp`**

`ClientConfig` is how a client built on `rmcp`, the Rust SDK for the Model Context Protocol (MCP), states its own identity. `ClientConfig::new` takes the client's capabilities and an `Implementation` holding a name and a version. The tutorial client, which uses `rmcp` 3.4, passes default capabilities and calls itself `mcp-client-rust` version `1.0.0`. If the config is left out, the client reports rmcp's crate name and version in place of its own.

```rust
let config = ClientConfig::new(
    ClientCapabilities::default(),
    Implementation::new("mcp-client-rust", "1.0.0"),
);
```